Which value belongs in an MCP server's allowed hosts when the server sits behind a Claude Enterprise MCP tunnel and refuses requests? Use the host and port from the internal URL of its route, written together, such as `docs-mcp.example.corp:8080`. Those two parts are what the server receives in `Host`. A server that refuses the header answers with 421, which the tunnel's proxy returns unchanged and records in its log as a `request completed` line with status 421.